Memory versions, redaction, and the Claude Console's views for reading and editing memories behave the same for Claude Managed Agents sessions in self-hosted sandboxes (beta) as for sessions on cloud environments. Running your own worker doesn't change them. The session's event stream also records the agent's memory activity: each read or write of a memory shows up there as an ordinary tool event.